Changing one setting on the server went smoothly for a garden-planning app's developer. The same kind of change to the pods that run the agent's commands was refused by Helm.

The difference lies in the two values files. Self-hosted Claude Managed Agents on Kubernetes installs from two Helm charts, `cma-server` and `cma-sandboxes`, and each one refuses `helm upgrade` when its values have no `release`. This developer had set it only in `cma-server-values.yaml`. The sandboxes chart reads `cma-values.yaml`, so the line has to be copied there too:

```yaml
release: 1.2.3
```

`1.2.3` stands for the release's version, which appears in the archive's name after the `v` and is also the tag on the images you built. Copying the line while first writing `cma-values.yaml`, before `helm install`, avoids the refusal later.